# Four mistaken beliefs about hand-written Claude agent loops

These corrections apply to an agentic loop written by hand with the Anthropic Python SDK: code that calls `client.messages.create`, runs the tools that Claude requests through `tool_use` blocks, and repeats.

**"Claude executes my tools."** In this pattern your program does. A dispatcher receives the name and input from the block, as in `run_tool(block.name, block.input)`, and has one branch for each tool plus a fallback:

```python
def run_tool(name, tool_input):
    if name == "create_calendar_event":
        return {"event_id": "evt_123", "status": "created", "title": tool_input["title"]}
    return {"error": f"Unknown tool: {name}"}
```

**"I should assemble a fresh `messages` array for each request."** Keep one list instead. It begins with the user's request and only grows, and handing it over as `messages=messages` gives every call the complete prior context.

**"The history only needs the tool results."** Claude's own reply goes in ahead of them, whole. The results follow as a list of `tool_result` blocks under the user role:

```python
messages.append({"role": "assistant", "content": response.content})
messages.append({"role": "user", "content": tool_results})
```

**"Tool definitions go out once, on the first call."** Anthropic's tutorial has two call sites, one ahead of the `while` statement and one that closes each iteration and reassigns `response`. Both send the definitions along with the same model and token limit. In the multi-tool version, each call looks like this:

```python
response = client.messages.create(
    model="claude-opus-5-6",
    max_tokens=1024,
    tools=tools,
    messages=messages,
)
```

Here `tools` is the array of tool definitions and `tool_results` is the list of result blocks gathered during the current pass.